Remove RBAC Group Member, the Claude API endpoint that takes a User out of an RBAC Group, answers a successful request with HTTP status 200 and a JSON body. An example body is:

```json
{
  "rbac_group_id": "rbac_group_012rppKaSVsmTo6NqRDXQXNF",
  "type": "rbac_group_member_deleted",
  "user_id": "user_01WxYzAbCdEfGhJkMnPqRsTu"
}
```

This is a `DeletedRBACGroupMember` object, with a group ID, a user ID and a fixed `type`. The endpoint is limited to Claude Enterprise organizations and cannot modify groups with source type `"scim"`, which come from an identity provider.